**Wain Kellum on the cultural work of AI transformation**

Canto CEO Wain Kellum said that once a CEO has become a builder, the remaining work of AI transformation is cultural. In Anthropic's "Voice of the CEO" interview on Canto's use of Claude, he listed three parts: changing how people work, changing each leader's view of their own job, and putting measurements in place so progress can be tracked. He added, "The work is never done." Canto is a digital asset management company with about 260 employees.